Uniqueness of custom tool names within an agent becomes a problem once a Claude Managed Agents (beta) self-hosted sandbox worker wraps a second MCP server. The SDK's client-side MCP helpers keep each server's names, so a `get_status` tool on both servers would yield a duplicate. The fix leaves the servers alone: declare a name such as `inventory_get_status` on the agent, and write its implementation to call `get_status` on the matching server. That self-defined tool is a prefixed wrapper.